The **Artifacts** view is where Claude Cowork live artifacts are listed. Live artifacts are those made in Cowork before August 19, 2026. A user opens the view by selecting "Artifacts" from the sidebar, and each live artifact there is marked with a "Cowork" label. At the top right, the "Filter by" dropdown narrows what is shown. In the new Claude experience, which combines chat and Cowork, some steps may look different.